Six Power BI tasks each have a named skill in one Claude marketplace listing. DAX measures go to `power-bi-dax-measures`, incremental refresh planning to `power-bi-incremental-refresh`, and report reconciliation to `power-bi-metric-reconciliation`. Slow reports are the subject of `power-bi-performance-diagnostics`, Power Query review belongs to `power-bi-power-query`, and refresh failures fall to `power-bi-refresh-triage`. The plugin whose listing shows these six as included is Power BI Skills - Automations.app.